**`agent.message` is the record; deltas are a preview**

The buffered `agent.message` event in a Claude Managed Agents stream (beta header `managed-agents-2026-04-01`) carries a message's complete content. The `event_delta` events ahead of it are best-effort and may stop under load, so the preview built from them is a scratch buffer. All deltas for a message can be shed, leaving the accumulated snapshot holding the previous message. Compare ids before comparing text. In this Python code, `snapshot` is the accumulated preview and `ev` the buffered event:

```python
def text_of(event):
    if event is None:
        return ""
    return "".join(block.text for block in event.content if block.type == "text")

preview = text_of(snapshot) if snapshot and snapshot.id == ev.id else ""
final = text_of(ev)
```